**One page, two audiences: the layout of "Additional resources"**

Documentation for Claude Platform (the Claude API with its SDKs and tools) includes a directory page titled "Additional resources". It is found at https://platform.claude.com/docs/en/about-claude/additional-resources and has two parts. The first collects learning resources. The second collects documentation formats optimized for AI ingestion, meaning material prepared for a language model to read.

The learning part has five entries: Quickstarts, Courses, the Claude Cookbook, the use case guides and the Glossary. Three of them supply applications, code or production guidance. Quickstarts are deployable applications, the Cookbook holds replicable samples and implementations, and the use case guides treat common use cases in depth. The remaining two, Courses and the Glossary, teach and define.

**Courses** are step-by-step lessons on building with Claude. They are hosted at https://academy.claude.com/courses, on the academy.claude.com host and not on platform.claude.com. They suit a learner who wants to be taken through the material one step at a time.

**The Glossary** is where key terms and concepts are collected, and its scope takes in both working with Claude and working with language models. Its address is https://platform.claude.com/docs/en/about-claude/glossary. It suits a reader who has one unfamiliar term to look up.

These two can be used side by side. A student partway through a course lesson who meets an unknown term can open the Glossary, read the entry and return to the lesson.

*Exercise.* Without looking back, name all five learning resources and state which one offers lessons. (Quickstarts, Courses, the Claude Cookbook, the use case guides, the Glossary; the lessons are in Courses.)